**Reply to a developer: coordinates for invoices that arrive from a partner's system**

You wrote that a partner's system supplies the invoices your app sends to the Claude API, some as PNG files and some as PDFs, and that you cannot change what it produces.

For the PNG files, correct the coordinates after Claude responds. The function you would otherwise use to pre-resize an image serves here too: given the upload's width and height and the limits of the model you called, it returns the size of the image Claude processed.

```python
import math

def count_image_tokens(width, height):
    return math.ceil(width / 28) * math.ceil(height / 28)

def resized_size(width, height, max_edge=1568, max_tokens=1568):
    def fits(w, h):
        return (math.ceil(w / 28) * 28 <= max_edge
                and math.ceil(h / 28) * 28 <= max_edge
                and count_image_tokens(w, h) <= max_tokens)
    if fits(width, height):
        return (width, height)
    if height > width:
        resized_h, resized_w = resized_size(height, width, max_edge, max_tokens)
        return (resized_w, resized_h)
    aspect_ratio = width / height
    lo, hi = 1, width
    while lo + 1 < hi:
        mid = (lo + hi) // 2
        if fits(mid, max(round(mid / aspect_ratio), 1)):
            lo = mid
        else:
            hi = mid
    return (lo, max(round(lo / aspect_ratio), 1))

print(resized_size(1075, 1520))              # (924, 1307)
print(resized_size(1075, 1520, 2576, 4784))  # (1075, 1520)
```

Divide Claude's x and y by that size for normalized values, then multiply by the original size if you want original pixels.

The two printed lines show why the tier matters. The defaults describe the standard tier, while high-resolution-tier models take `max_edge=2576` and `max_tokens=4784`. If a standard-tier model answered and you passed the high-resolution limits, your code would conclude that no resize happened, leave every point unscaled, and report no error.

The PDFs are a different case. The calculation starts from the pixel dimensions of an uploaded image, and with a PDF upload the pages are rasterized server-side at a size you don't control, so this correction does not apply. To use coordinates on those invoices, rasterize the pages to images yourself and resize them before uploading.